"The estimate is still being calculated. Should I cancel the old supplier contract when it's done?" Claude asks this in a restaurant purchasing tool and then stops. The developer has a cost estimate on the way and no pending call to reply to.

With async tools on the Claude Messages API, a slow call is first answered with `status: "running"`, and Claude may end its turn before it finishes. There is no wait call to answer in that case. The application waits until a running call has a result, then sends a `user` message with the late results, each a `tool_result` block with the original `tool_use_id`. Claude can respond by calling tools or by ending the turn again.

That message has the `user` role, but the manager didn't write it. Don't count it as the user's approval of a risky call such as the cancellation.